The `Get*` and `List*` IAM wildcards stop at secret values on Claude Platform on AWS. A principal that holds them through `AnthropicReadOnlyAccess`, `AnthropicInferenceAccess` or `AnthropicLimitedAccess` can read each vault, but never its credential secrets, and each webhook, but never its signing secret. Registered encryption keys appear as ARNs and metadata, with key material withheld. The organization's telemetry destinations are readable as well, except for their header values.